Reaching 10% of the 2.2 million domestic workers is the target that the National Domestic Workers Alliance set for its Claude-based support tool. Roughly 2,200 people were using it when Anthropic wrote its case study, following a March 2026 launch, and a wider rollout was planned. Typical requests are practical: wording a raise request, asking for time off, or composing an English message to an employer as a native Spanish speaker. The tool is called Ask Aya.